AgentMail's Claude connector treats a full email conversation as a thread that an agent can list, read, label and delete. The thread tools are `list_threads`, `get_thread`, `update_thread` and `delete_thread`. Alongside them the connector offers full-text search across both threads and messages, through two tools: `search_threads` for conversations and `search_messages` for individual emails.